**Could someone show me concrete state files for a Claude agent that works across sessions?**

One pattern pairs a structured `tests.json` with a freeform `progress.txt`. The JSON file has a `tests` array, whose entries use the statuses `passing`, `failing`, and `not_started`, plus overall counts:

```json
{
  "tests": [
    { "id": 1, "name": "authentication_flow", "status": "passing" },
    { "id": 2, "name": "user_management", "status": "failing" },
    { "id": 3, "name": "api_endpoints", "status": "not_started" }
  ],
  "total": 200,
  "passing": 150,
  "failing": 25,
  "not_started": 25
}
```

The `progress.txt` notes list the session's finished work, the next step, and reminders:

```text
Session 3 progress:
- Fixed authentication token validation
- Updated user model to handle edge cases
- Next: investigate user_management test failures (test #2)
- Note: Do not remove tests as this could lead to missing functionality
```